An escape-room design tool has a home-made function that guesses how hard each puzzle request is and assigns a number of reasoning tokens to it. The function dates from an earlier Claude model, and its guesses are often off.

That hand-set number belongs to extended thinking, the manual `budget_tokens` mode of earlier models. Claude Opus 5 has adaptive thinking instead: the model decides how much to think, steered by effort. The developer can retire the guessing function and use the effort parameter, whose Claude API default on Claude Opus 5 is `high`.

The lineup differs in one respect that matters when choosing a model. Claude Opus 5 and Claude Haiku 5.5 have adaptive thinking, while on Claude Fable 5.2, Claude Opus 5.6 and Claude Sonnet 5.6 adaptive thinking is always on.